**Decision guide: where to put `cache_control` in a Claude Messages API request**

An explicit cache breakpoint is `"cache_control": {"type": "ephemeral"}` attached to a specific block or tool, marking the end of a prefix for the prompt cache. Its position depends on which content repeats.

**A large document with changing questions.** Make `system` a list of text blocks. Put the instructions in the first block and the document, for instance a 50-page legal agreement, in the last, and mark that last block. The full system message is cached, while each user question remains uncached.

**A fixed set of tools.** Mark the final tool in the `tools` array, with `cache_control` at the same level as its `name`, `description` and `input_schema`. That tool and all earlier ones are cached together as one prefix.

**A growing conversation.** Use two marks: one on the system prompt's text block, and one on the final content block of the final user message, set on each turn. That message's `content` is passed as a list of blocks, so the marker has a block to attach to. In the Python SDK, the final message looks like this:

```python
{
    "role": "user",
    "content": [
        {"type": "text", "text": "Good to know."},
        {
            "type": "text",
            "text": "Tell me more about Mars.",
            "cache_control": {"type": "ephemeral"},
        },
    ],
}
```

**A latency-sensitive first request.** Pre-warm the cache with a `max_tokens: 0` request, marking the last block shared with real traffic, typically the system prompt. Warming does not suspend expiry. Under the default 5-minute lifetime, repeat the warm-up at least every 5 minutes, or choose the 1-hour cache duration when user requests are further apart.